**Q: I have `ANTHROPIC_AUTH_TOKEN` exported, plus an `Authorization` line in `ANTHROPIC_CUSTOM_HEADERS`. If I add `--profile work` to an `ant` command, which credential gets sent?**

On the latest version of `ant`, and provided you don't pipe a key or token to the command, the `work` profile's credential is used. The `--profile` flag makes Claude API requests ignore both `ANTHROPIC_API_KEY` and `ANTHROPIC_AUTH_TOKEN`. It also strips any `Authorization` or `X-Api-Key` line from `ANTHROPIC_CUSTOM_HEADERS`.

```bash
ant --profile work models list
```

That makes the flag the way to use a profile while either variable is set. `ANTHROPIC_PROFILE` doesn't do the same job, since an exported key or token takes precedence over the profile it names.